A Zoom Team Chat bot can get an access token just by presenting its app credentials to Zoom's token URL. This route comes with limits: it covers Team Chat bot operations only, it grants primarily the `imchat:bot` scope, and it returns no refresh token, which means an expired token is replaced by making the token request again. The Zoom plugin's OAuth flows guide, in Anthropic's knowledge-work-plugins repository, names this route Client Authorization (Chatbot) and calls it the simplest of Zoom's OAuth flows.

```
POST /oauth/token
grant_type=client_credentials
Authorization: Basic {CLIENT_ID:CLIENT_SECRET}
```